Two tokens live in Oskar's shell. One publishes packages to npm, and Claude never needs it while fixing bugs. The other talks to GitHub, and Claude uses it to read issues. Oskar, a freelance web developer, wants the first gone and the second usable without being readable.

Claude Code's `sandbox.credentials.envVars` setting handles both in one block:

```json
{
  "sandbox": {
    "credentials": {
      "envVars": [
        { "name": "NPM_TOKEN", "mode": "deny" },
        { "name": "GITHUB_TOKEN", "mode": "mask", "injectHosts": ["api.github.com"] }
      ]
    },
    "network": {
      "tlsTerminate": {},
      "allowedDomains": ["api.github.com"]
    }
  }
}
```

The `deny` entry removes `NPM_TOKEN` from the environment sandboxed commands start with. The `mask` entry gives them a sentinel value for `GITHUB_TOKEN`, and the sandbox proxy substitutes the real value on requests to `api.github.com`. Oskar puts this in `~/.claude/settings.json`, because Claude Code drops `mask` entries from project and local settings files.